All automated checks are green on a pull request that reworks how the Anthropic Terraform provider chooses which credentials to use. The reviewer asks whether green checks are enough.

They are not. REVIEW.md in anthropics/terraform-provider-anthropic says nothing in CI sees the breaking class "the same plan applies differently", so users meet it in production. The class covers:

- a value sent to a different API field or endpoint, or a request body that changed shape;
- changed credential and endpoint resolution: the precedence among `api_key`, `auth_token`, `profile` and the `ANTHROPIC_*` variables, a variable no longer read, a check on which organization or workspace the credentials act in added or dropped, and base URL handling;
- `Delete` no longer treating a 404 as done;
- `Read` no longer dropping a resource that is gone.

The credential rework fits the second item if it changes any of that behaviour.